**Q: Added `cache_control`, ran it once, barely faster. Broken?**

Probably not. In the Claude API, the first call that includes `cache_control` is the one that creates the prompt cache entry. It still has to process every token, so its timing is similar to a non-cached call. What it does differently is store those tokens in the cache for future use. In the Claude Cookbook tutorial from August 14, 2024, run on `claude-sonnet-4-5` with a book of about 187,000 tokens, the non-cached call took 6.86 seconds and the cache-creating call took 5.96 seconds. To confirm that your first call did its job, check `cache_creation_input_tokens` in the response's usage stats, then send the request again to see the benefit.